**Q: With Linked billing on the Claude API, how does Anthropic know which of my customers a request is for?**

A header tells it. Under Linked billing (beta), you send each request for a customer as your operator service account, your back end's own identity, and put the customer's user profile ID in `anthropic-user-profile-id`. The SDK sets that header from its user profile parameter, `user_profile_id` in Python. The request then counts in that profile's usage regardless of who pays.

```python
import anthropic

client = anthropic.Anthropic()

message = client.messages.create(
    model="claude-opus-5-6",
    max_tokens=1024,
    messages=[{"role": "user", "content": "Hello, Claude"}],
    user_profile_id="uprof_01HV9Z",
)
```

This call has no `billing_policy`, so you pay, and it is refused if Anthropic has limited your organization to billing customers.